**Q: Does the `anthropic` Rust crate follow semver? Can I take minor updates without worrying?**

Mostly, with an exception. Anthropic's Rust crate follows SemVer as Cargo defines it, but items in `beta` modules are allowed to change in a minor release. If your code depends on anything from a `beta` module, a minor update may change it, so check before upgrading.

Remember too that the SDK as a whole is in public beta. It is pre-release software, and Anthropic warns that continuing development may bring breaking changes that require you to update your code.